**Shipping a new version of an organization-owned Plugin**

To get new files for an existing organization-owned Plugin to members, upload them to the Plugin's `versions` path in the Claude API. Members are then served the uploaded version, with one exception: if the served version has been pinned, meaning fixed to a chosen stored version, the upload does not replace it.

```http
POST /v1/organizations/plugins/{plugin_id}/versions
```

The beta endpoint that accepts this upload is named Create Plugin Version.